# Deployment checklist: hosts for TypeScript Agent SDK applications

Each item pairs a host check with the `startup_failure_reason` value Claude Code reports when the check fails. The field needs Agent SDK v0.3.274 or later, and setting `CLAUDE_CODE_STARTUP_FAILURE_RESULTS` to `1` in the `env` option delivers the result for every value.

1. **Proxy.** Write each proxy setting as a complete URL. An incomplete one gives `proxy_invalid`.
2. **Temporary directory.** The per-user temp directory must be safe and creatable, or startup stops with `temp_dir_unusable`.
3. **Working directory.** Confirm it's still in place and readable. A deleted, moved, or unreadable directory gives `cwd_unavailable`.
4. **Version.** A Claude Code build below Anthropic's required minimum reports `cli_version_too_old`.
5. **Windows shell.** `shell_tool_missing` appears when Git Bash is missing and PowerShell is either missing or turned off with `CLAUDE_CODE_USE_POWERSHELL_TOOL`.
6. **User account.** Requesting bypass permissions mode while running as root is refused with `bypass_root`.
7. **Sandbox.** If the session requires the sandbox, as it does with `failIfUnavailable` on, and the sandbox can't start, the value is `sandbox_required_unavailable` (Agent SDK v0.3.314 or later). The `errors` text can end with `Set sandbox.failIfUnavailable=false to allow unsandboxed execution.`
8. **API provider.** Where managed settings list the providers the machine may use, a session configured for another provider, or for an endpoint those settings don't pin, gets `provider_not_allowed` (Claude Code v2.1.285 or later).
9. **Launch flags.** A flag or launch option that violates managed `disableSideloadFlags` produces `sideload_flags_disabled`, which requires TypeScript Agent SDK v0.3.331 or later and Claude Code v2.1.331 or later.